**`allowed-tools` and `!` commands in Claude Code skills**

The `allowed-tools` field and `!` commands are skill features whose availability in Claude Code depends on how the skill is delivered. Both can be used in a plugin skill, which is distributed inside a Claude Code plugin. Neither is supported in an MCP skill, which a Model Context Protocol (MCP) server serves. MCP skills have other unsupported features too, so authors should review the limits before serving one.